Asked to approve automatic vulnerability reviews for his team, a security engineer wants to know exactly when extra code runs inside a Claude Code session and what triggers it.

Claude Code's security-guidance plugin is built entirely on hooks, the mechanism for running your own code at specific points in Claude's loop. It registers these:

| Hook event | What the plugin does |
| :- | :- |
| `SessionStart` | Bootstraps its Python environment |
| `UserPromptSubmit` | Captures the working-tree baseline that the end-of-turn review diffs against |
| `PostToolUse` on `Edit`, `Write`, and `NotebookEdit` | Runs the per-edit pattern match |
| `Stop` | Runs the end-of-turn diff review in the background |
| `PostToolUse` on `Bash`, filtered to `git commit` and `git push` | Runs the commit and push review in the background |

The last row answers one of his questions: only commits and pushes made through Claude's Bash tool are reviewed. None of the layers block writes or commits.